Gideon edits long magazine features and wants every claim in a draft checked separately, with each check challenged before he trusts it.

The dynamic workflows recipe, number 08 in the Claude Agent SDK cookbook (`08_Dynamic_workflows.ipynb` in anthropics/claude-cookbooks), shows a pattern that fits: fan-out plus adversarial verification. One verifier runs per claim, in parallel, and a skeptic agent challenges each verifier before its verdict counts.

A dynamic workflow is a JavaScript orchestration script that Claude writes and a runtime executes across parallel subagents. The recipe covers triggering one from the SDK with the `Workflow` tool and `allowed_tools`, and streaming the run's progress. It also teaches how to read the generated scripts, which use `agent()`, `parallel()`, `pipeline()`, phases and structured output schemas. Gideon's developer can use that part to see how the checks were arranged.